The employment-legal plugin's `cold-start-interview` skill, from Anthropic's claude-for-legal repository, ends its closing note with a claim about time. In its words: "Ten minutes of setup gets you a working profile. A month of use gets you one that reads like you wrote it yourself." The profile in question is the practice profile, the configuration that setup writes and that the note says gets better as the plugins are used.